**Skills, as defined by skill-creator**

Skills are modular, self-contained packages that extend Claude's capabilities by providing specialized knowledge, workflows and tools. This definition comes from the skill-creator guide, whose original text is kept in the plugin-dev plugin of the anthropics/claude-plugins-official repository. The guide compares skills to "onboarding guides" for specific domains or tasks. In its account, a skill transforms Claude from a general-purpose agent into a specialized agent equipped with procedural knowledge that no model can fully possess.